In the review-reputation skill of Anthropic's Small Business plugin, each kind of backbone connector contributes different data. A CRM gives tickets and feedback. A payments connector gives disputes and refunds. A storefront gives order history, meaning who bought what and when, along with fulfillment and refund patterns. For Shopify, the skill reads orders, fulfillment times and refunds as behavior rather than opinion, and the details are covered in its `churn-signals.md` file.